Members of a high-school robotics club ask programming questions through a small chat tool, and the mentor wants a standing instruction that examples be in Python, the language the robot runs. She is unsure what form that instruction takes in code.

In the Anthropic Python SDK it is the system prompt, passed as the top-level `system` argument of `client.messages.create`. A plain string is enough:

```python
response = client.messages.create(
    model="claude-opus-5-6",
    max_tokens=16000,
    system="You are a helpful coding assistant. Always provide examples in Python.",
    messages=[{"role": "user", "content": "How do I read a JSON file?"}]
)
```

If she later adds the club's long handbook and wants it cached, `system` also accepts a list of text blocks, and a block can carry `cache_control`:

```python
system=[{"type": "text", "text": STABLE_SYSTEM, "cache_control": {"type": "ephemeral"}}]
```

Here `STABLE_SYSTEM` is the variable holding the unchanging prompt text.